A session in Claude Managed Agents (beta) stores the conversation history server-side. Your client's job is to send events, such as `user.message`, and to receive events back. This differs from an agent loop built on the Messages API, where the application maintains the history array itself and passes it back with the request on every turn.